**Example prompts for the Operations plugin**

The Operations plugin's page in the Claude marketplace shows four uses, each with a sample prompt:

- Process Documentation: "Document our end-to-end order fulfillment process with decision points and SLAs"
- Vendor Management: "Compare proposals from three vendors and summarize trade-offs"
- Change Management: "Draft a change management plan for our CRM migration"
- Capacity Planning: "Analyze our current team utilization and forecast hiring needs for Q3"

SLAs are service level agreements, and CRM stands for customer relationship management.